**Does a customer's access token work on every endpoint?**

*I assumed that once someone links, their token replaces our credential across the whole Claude API.*

It doesn't. With Claude Platform linked billing, which is in beta, some endpoints don't take a customer's access token, and Message Batches is one of them. Using the token on such an endpoint returns `403 permission_error` with no error code. Send the request as your app's operator service account instead.

For Message Batches, changing the credential doesn't let the customer pay. A batch request that bills a customer comes back as an `errored` result with `invalid_request_error`, so it must be billed to you. If Anthropic has limited your organization to billing customers, creating a batch returns a 403 as well.